After each deploy of a concert listings agent, its developer wants the script to print what site restrictions the new agent actually holds, instead of trusting the input file.

The agent object that Claude Managed Agents (beta header `managed-agents-2026-04-01`) returns has that information. In the Python SDK, `client.beta.agents.create` returns an agent with a `tools` list. Find the built-in toolset by its `type`, then convert each of its per-tool `configs` with `to_dict()`:

```python
import json

client = Anthropic()

agent = client.beta.agents.create(
    name="Concert Listings Agent",
    model="claude-opus-5-6",
    tools=[
        {
            "type": "agent_toolset_20260401",
            "configs": [
                {"name": "web_fetch", "blocked_domains": ["ads.example.com"]},
            ],
        }
    ],
)

for tool in agent.tools:
    if tool.type == "agent_toolset_20260401":
        print(json.dumps([config.to_dict() for config in tool.configs], indent=2))
```

The `type` check selects the toolset, and `to_dict()` turns each config into a dictionary that `json.dumps` can print in the deploy log.